When an engineer who deployed a tunnel to private Model Context Protocol (MCP) servers leaves the company, the departure does not invalidate the tokens they touched. A connect token they handled should be replaced. A setup token should be revoked by a member with the Owner or Primary Owner role, followed by a check of the certificate authorities (CAs) on the tunnel. Claude Enterprise MCP tunnels list this best practice as replacing tokens when people leave.